A support engineer is looking at a Workday session in which tools are available but there is no way to read resources. She needs to know whether the Sana from Workday plugin has a fallback for that case.

It does, in the skill named `workday-tools-only`. The skill is for a Workday session that has tools but cannot read MCP resources. The sign of that situation is that these two tools are absent:

```
ListMcpResourcesTool
ReadMcpResourceTool
```

In such a session, the skill's description tells Claude to prefer two other tools as the substitute:

```
list_workday_plugin_skills
get_workday_plugin_skill
```

The engineer's check is to see whether the session has `ListMcpResourcesTool` or `ReadMcpResourceTool`. If it has Workday tools but neither of those, `workday-tools-only` is the skill that applies.